**What MCP Roots does**

Roots is a standardized way for Model Context Protocol (MCP) clients to expose filesystem "roots" to servers. A root points to a directory or file that the client considers relevant, and knowing the roots lets a server focus its operations on those places. Servers can request the list of roots from any client that supports the feature. Roots is deprecated as of MCP protocol version `2026-07-28`, so new implementations SHOULD NOT adopt it.